# Dashboard Spec: Watching Priority Tier on the Claude Messages API

Priority Tier is a legacy Claude API service tier that serves requests ahead of all other traffic, and only organizations with an existing capacity commitment have it. This spec lists three panels for such an organization.

**Panel 1: capacity left.** When a request uses `service_tier="auto"` and targets a model that has a commitment, the response carries six headers:

| Header | Sample value |
| --- | --- |
| `anthropic-priority-input-tokens-limit` | `10000` |
| `anthropic-priority-input-tokens-remaining` | `9618` |
| `anthropic-priority-input-tokens-reset` | `2025-01-12T23:11:59Z` |
| `anthropic-priority-output-tokens-limit` | `10000` |
| `anthropic-priority-output-tokens-remaining` | `6000` |
| `anthropic-priority-output-tokens-reset` | `2025-01-12T23:12:21Z` |

Parse the limit and remaining values as numbers and the reset values as timestamps. Plot input and output on separate lines, because each has its own limit and reset time.

**Panel 2: eligible versus assigned.** Record two signals for every response. The presence of the `anthropic-priority-*` headers means that the request was eligible for Priority Tier, and that holds even when it was over the limit. The tier that the request actually received is in the response body, under `usage.service_tier`, with a value such as `"priority"`. Counting headers alone would overstate Priority Tier use, so chart both counts.

**Panel 3: declined requests.** Place this panel next to the regular rate limits. A request assigned to Priority Tier draws on Priority Tier capacity and on the regular rate limits together. If serving it would exceed those rate limits, the API declines it, so a high number in Panel 1 does not guarantee that a request gets through.